`unzip` and `tar` must be on the `PATH` of a host that runs the TypeScript SDK self-hosted worker for Claude Managed Agents (beta), and the host needs Node.js 22 or later. The Python SDK and Go SDK workers need no additional binaries, since they use their standard libraries for archive extraction. Every worker still requires a Linux or macOS host with `/bin/bash`, and memory stores add requirements of their own.